**What do I build and create first when installing the `cma-egress` gateway for self-hosted Claude Managed Agents on Kubernetes?**

An image, a P-384 certificate authority, and a gateway key. Use OpenSSL 3.0 or later, work from the top of the installed release's archive, and reuse your deployment's `REGISTRY`, `TAG`, and `PLATFORM` variables.

```bash
docker buildx build --platform "$PLATFORM" -f kubernetes/egress/Dockerfile -t "$REGISTRY/cma-egress:$TAG" --push .

(umask 077 && openssl req -x509 -newkey ec -pkeyopt ec_paramgen_curve:P-384 -pkeyopt ec_param_enc:named_curve -nodes -days 825 \
  -subj "/CN=cma-server egress gateway" \
  -addext "basicConstraints=critical,CA:TRUE,pathlen:0" \
  -addext "keyUsage=critical,keyCertSign,cRLSign" \
  -addext "subjectKeyIdentifier=hash" \
  -keyout egress-ca.key -out egress-ca.crt)
kubectl -n cma create secret tls cma-egress-ca --cert=egress-ca.crt --key=egress-ca.key
kubectl -n cma-server create configmap cma-egress-ca --from-file=ca.crt=egress-ca.crt
GATEWAY_KEY=$(openssl rand -hex 32)
printf %s "$GATEWAY_KEY" | kubectl -n cma create secret generic cma-egress-gateway-key --from-file=gateway-key=/dev/stdin
printf %s "$GATEWAY_KEY" | kubectl -n cma-server create secret generic cma-egress-gateway-key --from-file=gateway-key=/dev/stdin
unset GATEWAY_KEY
```

`cma-egress-ca` is a TLS Secret in `cma` and a ConfigMap in `cma-server`; the gateway key goes into both namespaces. Delete `egress-ca.key` afterward.